**What goes in `{id}` for the Claude Tag Slack channel delete? Channel name?**

Not the name. In the beta Claude API endpoint `DELETE /v1/organizations/claude_tag/slack_channels/{id}`, the `id` path parameter is a string containing the channel's identifier, and that identifier starts with `slch_`. Put it in a shell variable and use it as the last path segment:

```bash
curl https://api.anthropic.com/v1/organizations/claude_tag/slack_channels/$ID \
    -X DELETE \
    -H 'anthropic-version: 2026-10-21' \
    -H 'anthropic-beta: experimental-claude-tag-2026-10-21' \
    -H "Authorization: Bearer $ANTHROPIC_API_KEY"
```

If the value in `$ID` doesn't begin with `slch_`, it isn't the identifier that this endpoint expects. Confirm it is the right channel before running the command, because the Claude Tag data deleted by a removal can't be restored.